**Q: Our researchers use the Claude Science plugin in chat all day, yet the `science` number in our usage report looks small. Am I reading it wrong?**

You may be missing usage filed under other products. With `group_by[]=product` on the Claude API's beta endpoint `GET /v1/organizations/analytics/usage`, the value `science` is Claude Science. Use of the Claude Science plugin in chat and Cowork, however, can be reported under `chat`, `cowork` or `chat_cowork_unified` instead. That last value is Chat and Cowork unified, meaning Cowork's features inside claude.ai chat.

So the `science` row may not include your researchers' plugin activity, and part of it can be sitting in those three other rows.